`MEETING_STATUS_INMEETING` is the callback in which recording begins in the raw-recording flow of the Zoom plugin's `meeting-sdk/linux` skill, written for the Zoom Meeting SDK for Linux. There the bot fetches the recording controller and fails if it is null, confirms that `CanStartRawRecording()` returns `SDKERR_SUCCESS`, then calls `StartRawRecording()` and checks that result too.

```cpp
// In MEETING_STATUS_INMEETING callback:
auto* record_ctrl = meeting_service->GetMeetingRecordingController();
if (!record_ctrl) {
    throw std::runtime_error("recording_controller_unavailable");
}

if (record_ctrl->CanStartRawRecording() != SDKERR_SUCCESS) {
    throw std::runtime_error("raw_recording_not_permitted");
}

SDKError record_err = record_ctrl->StartRawRecording();
if (record_err != SDKERR_SUCCESS) {
    throw std::runtime_error("start_raw_recording_failed");
}
```